**Separating reasoning from the answer in a Claude API response**

One extended thinking response from Claude can mix three kinds of content: reasoning text, encrypted reasoning and the final answer. Each lives in a different attribute in the Python SDK, namely `block.thinking`, `block.data` and `block.text` in that order. Code learns which attribute to read by checking `block.type`, whose matching values are `"thinking"`, `"redacted_thinking"` and `"text"`. These list comprehensions sort a Claude Sonnet 5.5 response into the three groups:

```python
thinking_blocks = [block for block in response.content if block.type == "thinking"]
redacted_blocks = [block for block in response.content if block.type == "redacted_thinking"]
text_blocks = [block for block in response.content if block.type == "text"]
```